Three platforms with Amazon or AWS in their names offer Claude Opus 4.8, and no two of them share a model ID. The amount of prefix varies with the platform:

- No prefix, for Claude Platform on AWS: `claude-opus-4-8`
- An `anthropic.` prefix, for Amazon Bedrock: `anthropic.claude-opus-4-8`
- A `global.anthropic.` prefix, for Amazon Bedrock (bedrock-runtime): `global.anthropic.claude-opus-4-8`

A developer identifies the platform first and then picks the matching ID from these three.